Finding and reading meeting content in Claude involves a group of seven tools. Searching and querying are covered by `search_meetings`, `search_transcripts` and `query_granola_meetings`. Retrieval is covered by `get_meetings`, `get_meeting_transcript`, `get_agent_brief` and `get_meeting_attachment`. All seven belong to the Granola plugin and appear in the tool list on its Claude Marketplace listing. Granola is an AI notepad for meetings, and a Business or Enterprise plan is required for its transcripts.